**I'm sketching an architecture doc. How many kinds of data should I list for the bucket we'd connect to Enterprise Frontier Safeguards, and what are their names?**

List three. A customer-owned storage bucket, meaning a bucket in your own cloud account used with Enterprise Frontier Safeguards (EFS, in beta), can hold these categories:

- **Sealed Safety Data:** prompts, responses, and model reasoning, encrypted in Anthropic's format.
- **Transcripts:** readable copies of a prompt and response, for your team to read.
- **Safety Correspondence:** Safety Cases, Safety Notices, and your Safety Case Responses, and never prompts and responses.

EFS requires your bucket for Sealed Safety Data. Whether Transcripts and Safety Cases must also go there depends on your platform: on Claude Platform it's optional.